Remote Control links the Claude app for iOS and Android to a Claude Code session that is running on your own computer. You drive the session from the phone, while code execution and filesystem access stay local. It is the right choice when the work needs your local filesystem, tools, or MCP servers. Remote Control requires a claude.ai account, and your machine must be on with Claude Code or the Desktop app running.